The Zoom plugin's performance checklist for the Zoom Meeting SDK, in Anthropic's knowledge-work-plugins repository, covers high CPU usage, gallery view availability and low-end devices. It has three items. The first is to reduce subscribed video streams or lower quality where supported. The second is to avoid rendering unnecessary DOM or video elements in Component View, the npm-based web integration. The third is to confirm device and browser constraints, since some behavior is expected.